**Q: My MCP server implements an official extension. That means every client that connects will start using it automatically, right?**

No. Extensions in the Model Context Protocol (MCP) are always opt-in, and both sides have to opt in. A client uses an extension only if the client and the server each declare support for it in the `extensions` field of their capabilities. If your server declares it and the client doesn't, or the reverse, the extension isn't used.

On the client side, the declaration goes in the `extensions` field of the `io.modelcontextprotocol/clientCapabilities` that the client sends in each request's `_meta`. The client learns what your server supports by reading the server's `extensions` from its `server/discover` response.